**I never set `AllowedCallers`. Why would it affect my results?**

*Someone told me that setting changes which code execution block comes back in Go. It appears nowhere in my code, so I figure I can ignore it. My request has web search and code execution.*

You inherit it through a default. The web search tool `web_search_20260209` and its later versions list code execution in their `AllowedCallers` by default. Whenever another tool in the request lists code execution there, the output can arrive as a `CodeExecutionToolResultBlock` rather than a `BashCodeExecutionToolResultBlock`.

A handler written with the Anthropic Go SDK that matches only the bash block can miss that output, so cover both:

```go
switch b := block.AsAny().(type) {
case anthropic.BashCodeExecutionToolResultBlock:
    fmt.Println("bash result type:", b.Content.Type)
case anthropic.CodeExecutionToolResultBlock:
    fmt.Println("result type:", b.Content.Type)
}
```